A user whose modernized module falls short of full proof needs to know what to do about it. Each reason behind a PARTLY PROVEN or NOT PROVEN verdict is therefore converted by Claude into a command for the next step, one reason at a time and in the order the reasons appear. Those two verdicts sit beside a third, PROVEN, which is handled differently. This instruction comes at the finish of `/code-modernization:modernize-verify`, the Code Modernization plugin's independent re-check that new code matches legacy behavior.